A billing consultant with clients in Texas, Florida and Illinois wants each state's Medicaid rules on his laptop without creating portal accounts. According to the state Medicaid policy checklist in the fraud-detection skill of Anthropic's anthropics/healthcare repository, all three states' documents can be fetched with curl, the command-line download tool, with no login.

Texas publishes its provider manual, the TMPPM, as monthly per-chapter PDFs on tmhp.com. Florida's Medicaid agency, AHCA, publishes its 59G-4 coverage policies as about 80 per-service PDFs. In Illinois, HFS publishes Chapter-200 handbooks as per-specialty PDFs, labeled A-200 through T-200. One gap matters for the consultant: the checklist notes that HCBS (home- and community-based services) waivers are not on the Illinois Chapter-200 index, so that page will not supply them.